**Grouping Claude Tag access by kind of work**

One kind of work in Claude Tag, such as support triage, can call for several pieces at once: connectors to services, repositories, allowed domains, plugins, and instructions. Claude Tag lets these pieces be collected under a single name so that Claude uses them together for that work. The resulting named set is called a bundle.